To show an agent taking an issue through to a merged pull request, the Claude Managed Agents cookbook `CMA_orchestrate_issue_to_pr.py` gives it a mocked maintainer workflow to operate on. That mock is self-contained, and it reaches the agent as a zip that the cookbook builds from a single directory. In the anthropics/claude-cookbooks repository on GitHub, the directory in question is `managed_agents/example_data/orchestrate`. Claude Managed Agents is the hosted runtime from Anthropic for agents that keep state and use tools.